# True or false: five claims about EFS on AWS and Google Cloud

Each claim concerns a company offering Enterprise Frontier Safeguards (EFS) to its customers on Claude Platform on AWS or Claude Models on Google Cloud (Anthropic managed).

**1. "We're an approved company, so we can go straight to setup."**
False. Approval removes the access request. The company must still accept the terms, then wait for its Anthropic account team's confirmation before starting the remaining setup steps.

**2. "Accepting the terms is an admin's job."**
True. An admin does it in the Verification Portal, reached by clicking **Open Verification Portal** on the Claude Console's Grants or Programs page (https://platform.claude.com/settings/grants).

**3. "That same portal gets our own engineers EFS in our internal organization."**
False. For the company's own team's work in an internal organization, the route is the account team and not the portal.

**4. "We can create things now and bring in the account team afterward."**
False for two options. A company that wants one user profile for its whole application asks the account team before creating any user profiles. A company setting up a customer's own bucket and key asks the team for the steps before the customer creates anything.

**5. "Any Claude Platform organization of ours can download the eligibility list."**
False. The list, which figures in onboarding customers, is downloaded with the API from a Claude Platform organization that meets two conditions together: it is approved to offer EFS, and it has accepted the EFS terms. Without such an organization, the company can ask the account team to send the file.